**How to weigh evidence in Claude API cost work**

Three kinds of evidence turn up when a team tunes a Claude app for cost, and each one needs its own check.

**Published figures.** Numbers in guidance on Claude cost-reduction searches come from representative benchmark evals or, where labeled, from practitioner reports. Use them to anticipate the general pattern of results, then measure again on the application's own eval, its test of output quality.

**Reports from first-party product surfaces.** Someone may observe that a change kept the prompt cache intact in a first-party product. That observation does not transfer to API customers, since the serving path is different. Test the claim with an API-side probe, a set of direct requests whose billing can be inspected. One raw-API probe shows what such evidence looks like. On a current top-tier Claude model, it switched the top-level effort mid-conversation 3 times, and the full prefix (the cached leading part of the prompt) was re-billed all 3 times. Across 9 continuations at unchanged effort, it was never re-billed.

**Your own cost readings.** These can mislead as well. A search with an eval includes a model × effort walk, which steps through combinations of model and effort. Any step can silently break a cache that had been healthy, and the resulting cost increase resembles model behavior. Verify cache health again at each step of the walk, and trust the cost reading only afterward.